While reviewing disk usage on a shared server, Anton finds a new hidden folder in several home directories and wants to know what each part is for.

It belongs to Claude Desktop's SSH remote sessions, which write into the SSH user's `~/.claude/remote/` folder on the host. Inside it, `srv/<version>/` holds the remote server and `ccd-cli/` holds the Claude Code engine, the two programs that run on the host for a session. The `run/<id>/` folder contains the server's socket, token, and log, so that's where Anton finds the remote server's log. Plugins synced from the user's device go in `plugins/<id>/`. Finally, `session-folders/` is the remote server's record of the folders that sessions have worked in.